"Test the new project" is step 4 of the no-gap Docker Compose change for a Claude Enterprise MCP tunnel, where a second Compose project runs beside the first. Make tool calls from Claude, and read the proxy log of the new project, whose name is in the shell variable `NEW`:

```bash
docker compose -p "${NEW:?}" logs mcp-proxy
```

Keep making calls until this log shows `request completed` with status `200` or `202`. Move on to stopping the first project only if no call fails.